The status **Not copied to your storage** has a fix that you can apply yourself. It can appear in **Cases, transcripts**, under **Data retention** on the Claude Console Workspaces page, for an Enterprise Frontier Safeguards workspace on Claude Platform on AWS (beta). Open that workspace's Data retention page, select your bucket under **Safety Case and Transcript storage**, and click **Save**. Once saved, that setting can't be cleared while the workspace remains on EFS.